**`kubectl get pods` after a self-hosted Agent Proxy rollout**

`kubectl get pods` is the follow-up to a successful `kubectl rollout status` on the Kubernetes Deployment of Claude Code's self-hosted Agent Proxy. Run it in the same namespace as the Deployment, which is `agent-proxy` in the example manifests, and look at each pod's status. Check the proxy once none of the pods is `Terminating`. If the Deployment runs several replicas, check each pod by name.